**Improving one aspect of a Claude-generated frontend**

When only one aspect of a design should improve and the rest should stay unchanged, give Claude guidance on that single dimension. The Claude Cookbook frontend aesthetics guide (October 21, 2025) recommends this and uses fonts as its example. Its Python notebook joins the base system prompt, which requests self-contained HTML, to a block of font advice inside `<use_interesting_fonts>` tags. The helper `generate_html_with_claude` then sends the combined system prompt and the page request (`USER_PROMPT`) to `claude-sonnet-5-5`. The font block is stored as `TYPOGRAPHY_PROMPT`:

```python
# Generate with typography-only guidance
generate_html_with_claude(BASE_SYSTEM_PROMPT + "\n\n" + TYPOGRAPHY_PROMPT, USER_PROMPT)
```